**The `Space` key for voice dictation in Claude Code**

`Space` is the voice dictation key in an interactive Claude Code session. It does this job only once voice dictation has been enabled. Holding the key down records your speech. If you would rather tap than hold, run this command to switch to tap-to-toggle:

```text
/voice tap
```

The binding is not fixed, so you can rebind dictation to a different key.